**My manager wants a two-year usage trend for our Claude for Government tenant. I assumed I could pick any start date on the tenant Analytics page. Can I?**

No, the range has two limits. On the **Analytics** page (beta) in the Claude for Government tenant admin portal, the range must fall within the last 365 days, counting today, and it can't start before July 1, 2026. Both conditions apply, so a two-year trend isn't available from this page.

Within those limits, set **First day** and **Last day** and click **Apply**. The days are UTC days, so they may not line up with calendar days in your local time zone.